`fromEnv()`, called directly on `AnthropicOkHttpClient`, creates an Anthropic Java SDK client with no builder chain. It reads three system properties, `anthropic.apiKey`, `anthropic.authToken` and `anthropic.baseUrl`, or their environment variable counterparts, `ANTHROPIC_API_KEY`, `ANTHROPIC_AUTH_TOKEN` and `ANTHROPIC_BASE_URL`. When a property and its matching variable are both set, the system property takes precedence.

```java
import com.anthropic.client.AnthropicClient;
import com.anthropic.client.okhttp.AnthropicOkHttpClient;

AnthropicClient client = AnthropicOkHttpClient.fromEnv();
```